A podcast-production tool routes jobs to different Claude models: one for episode titles, another for show notes. The maintainer wants generated text to stay marked as AI-written and keeps a spreadsheet of which routes tweak the sampling parameters `temperature`, `top_p`, or `top_k`. She needs to know which rows to audit.

Anthropic's text watermark comes with guidance to omit those three parameters when output must carry it, because a non-default value might leave the text without the watermark. That guidance applies to six models:

- Claude Opus 4.6
- Claude Sonnet 4.6
- Claude Opus 4.5
- Claude Sonnet 4.5
- Claude Haiku 4.5
- Claude Opus 3, for which model access is on request

Every route in her spreadsheet that calls one of these models is a row to audit, and any of the three parameters found there should come out of the request.